Three SMS operations in Zoom Phone fall under a single OAuth scope. They are listing a user's SMS sessions in descending order, syncing SMS by session ID and getting SMS session details. For all three endpoints, the granular scopes reference in the Zoom plugin for Claude offers an unsuffixed form, an `:admin` form and a `:master` form. The scope in question has the singular name `phone:read:sms_session`.